`previous_message_id` should receive a streamed response's `id` only after that stream has delivered `message_stop`. The field belongs to the continue request of a Claude message thread (beta, header `message-threads-2026-08-12`), the Messages API feature that stores a conversation so later requests send just the new messages:

```json
"thread": {"type": "continue", "previous_message_id": "<previous response id>"}
```

The `id` is available much earlier, in `message_start`, but a continue request sent before `message_stop` can return a 404.